**Definition of done in Claude Tag**

A definition of done is the end condition written into a task for Claude Tag, which is Claude working in Slack when someone tags it. Every task needs one. Claude runs each task in its own thread, and with no stated end condition Claude has no grounds to declare that thread finished, while the requester has no point at which to stop checking it. The costs are uneven: opening a thread takes a single sentence, but closing it takes attention, since the requester reads the output, judges whether it is right and replies.